Once an account health task in Claude Cowork has been refined to fit your standards, that effort can carry into later runs. Tell Cowork: "Make what we've done in this task so far into a skill, or edit the /pipeline-review skill with my feedback." The result is either a new skill built from the task or a customized version of a plugin skill, since skills from plugins like Sales are meant to be adapted to your practices and expertise.